Priya runs sales operations for a furniture wholesaler. Every Monday she explains the same pipeline workbook to an assistant in Excel, then opens PowerPoint and explains it all again before asking for slides. She wants one conversation that covers both.

The Claude add-ins for Microsoft 365 handle this with cross-app mode. Claude can coordinate between Claude for Excel, Claude for PowerPoint, Claude for Word, and Claude for Outlook, reading from one app and making changes in another within a single conversation, so Priya stops switching apps and re-providing context. She needs a paid plan (Pro, Max, Team, or Enterprise), a direct sign-in with her Claude account, and the add-ins installed from Microsoft AppSource. With "Let Claude work across files" turned on in each add-in's Settings and both files open, she can ask Claude to move pipeline numbers from the workbook onto a slide.